**I assumed Claude API environments always run in Anthropic's cloud. Is that the only choice?**

No. When you create an environment with the beta endpoint `POST /v1/environments`, its `config` takes one of two types. `"type": "cloud"` creates an Anthropic Cloud environment, and `"type": "self_hosted"` creates a self-hosted one.

The two differ in what else you can set. A `cloud` config has two optional fields: `networking` for the network policy and `packages` for packages to install. A `self_hosted` config consists of the `type` field alone, with no `networking` or `packages` settings.

```json
{"name": "cloud-env", "config": {"type": "cloud", "networking": {"type": "unrestricted"}}}
```

```json
{"name": "own-env", "config": {"type": "self_hosted"}}
```